**`output_config.effort` first, prompt steering second**

`output_config.effort` is the first thing to raise when the goal is more frequent or deeper thinking from Claude. Steering thinking from the prompt comes next, after effort has gone up. Since effort sets how much work goes into the whole Claude API response, a higher level affects more than the thinking. These fields request `high` effort on Claude Opus 5:

```json
{
  "model": "claude-opus-5",
  "output_config": {"effort": "high"}
}
```